Priya runs the platform team at a shipping company on Claude Enterprise. Months ago she heard about a way to let Claude reach internal tool servers, and now she wants to know whether that feature has left its early testing stage before she plans a rollout around it.

It has. Anthropic announced in the Claude changelog that MCP tunnels became generally available on Claude Enterprise. An MCP tunnel is a link that connects Claude to MCP servers running inside an organization's private network, with no need to open inbound firewall ports. The changelog entry lists the product as Claude and the account type as Enterprise.

Priya's next steps follow from the same announcement. She contacts her Anthropic account team to get access, confirms that her organization is not HIPAA-ready (tunnels are not available to those organizations), and reads the MCP tunnels docs to get started.